**Which TypeScript SDK version first covered Managed Agents and the beta advisor tool?**

A TypeScript developer checking whether an installed copy of Anthropic's SDK is recent enough for these April 2026 features has two version numbers to compare. The release of 2026-04-09, numbered 0.87.0, introduced the advisor tool in beta. The release just before it, dated 2026-04-08 and numbered 0.86.0, was the one in which `anthropic-sdk-typescript` added support for Claude Managed Agents.